Claude Code accepts a `/claude-api` prompt that helps configure customer-managed encryption keys (CMEK) when the key lives in AWS KMS. CMEK setup with AWS KMS means creating the key, giving Anthropic access to it, and putting it to use in Claude Platform or Claude Enterprise. The prompt is typed into Claude Code as follows:

```text
/claude-api help me configure a customer-managed encryption key with AWS KMS
```